**Receiving the agent's reply in pieces on Amazon Bedrock**

A chat interface built on Claude Managed Agents (beta) on Amazon Bedrock can show the agent's reply growing as it is written instead of waiting for the finished event. The pieces arrive as `content_delta` fragments on the Stream Session Thread Events connection, on a best-effort basis, with the full content in the final event once it is produced. To receive them, the client adds `event_deltas[]=agent.message` to the query string of `GET /anthropic/v1/sessions/{session_id}/threads/{thread_id}/stream`.